**Running a hook on one tool or on all tools (Python Agent SDK)**

A hook that checks shell commands belongs on Bash calls, while a hook that logs activity should see each tool the agent uses. The Python Agent SDK handles the first case with the value `"Bash"` and the second by giving no match value at all. A validation step can be granted 2 minutes with the number `120`; otherwise the event's own default timeout governs it.

```python
"PreToolUse": [
    HookMatcher(matcher="Bash", hooks=[check_command], timeout=120),
    HookMatcher(hooks=[log_call]),
]
```

`check_command` and `log_call` are your callbacks. These two settings are the `matcher` and `timeout` arguments of `HookMatcher`.